**Questions and answers: when the rfq-to-quote design step does not go to plan**

These answers cover step 7 of the rfq-to-quote skill in the Claude for Manufacturing plugin, which builds an estimating model in Fusion.

*A line was meant to reuse another part's model. Why was it built from the drawing?*
Path `B` applies when a line has a drawing plus a different prior part's model. It opens that model, applies the drawing's changes and saves the result as a new document. When the prior model is unavailable, or the changes are not among its parameters, the line falls back to path `C2`, the normal case, which builds from the drawing in a new document.

*Can the prior model be damaged by a path B run?*
The skill's rule is that the prior model is never overwritten.

*How is a fallback reported?*
Claude is told to name the path that actually ran. A B line built from the drawing because the prior model was not there is reported as C2 with the reason, never as path B. The B label would suggest to the estimator that proven geometry from a prior part was reused, which did not happen.

*Why was I asked to restart Fusion before anything was modeled?*
The C2 build begins with a read-only listing of bodies and sketches, and a fresh document should list none. Anything found there means the add-in is replaying an earlier script, so the instruction is to stop and request a restart.

*Why did the step fail after the model was built?*
A second integrity check confirms by name that each new body and sketch was created by this step. Whatever else appears is foreign geometry, which fails the step for that line. Both lists are recorded, and you are told to restart Fusion.